A self-hosted sandbox for Claude Managed Agents, where tools execute on your infrastructure, is set up in four steps:

1. Create an environment with `config: {type: "self_hosted"}`, which returns an `env_...` ID.
2. Generate an environment key in the Console, on the environment page.
3. Run a worker, using either the SDK's `EnvironmentWorker.run()` or the CLI command `ant beta:worker poll`.
4. Have sessions reference `environment_id=env_...`, exactly as they would for a cloud environment.